Check your runtime version before adding Model Context Protocol (MCP) conversion functions to a Java or Python project that calls Claude. A Java service on version 8 runs Anthropic's base Java SDK, yet it must move to 17 or later to add the separate helper artifact, `anthropic-java-mcp`. A Python interpreter must be at 3.10 or later to install the helpers' package, the SDK's `mcp` extra. Both packages deliver the client-side MCP helpers, meant for applications that manage their own MCP client connection.